One request from the owner, one response from Claude: that is the intended exchange when a small-business owner says something like "catch me up on the business." To get there, Claude is instructed to send out all of its tool calls immediately and in parallel, with no permission questions first, and then to deliver the whole briefing, known as the pulse, at once. The instruction belongs to the business-pulse skill in Anthropic's small-business plugin.